**My Claude chatbot leaves people looking at a spinner for ages. Is there anything I can do about the wait?**

Yes, use response streaming in the Claude API. A full reply can take 10-30 seconds to generate, and in a chat application that whole stretch shows up to the user as a loading spinner. Streaming changes what the user sees during that time: text appears chunk by chunk while Claude is still generating it, so the app feels much more responsive. In the Claude Python SDK, you can turn it on by passing `stream=True` to `client.messages.create`, or you can use `client.messages.stream`, which hands you the text pieces directly.